Claude's `redirect_uri`, the address in the authorization request that Claude sends your server, is off limits in two outcomes of sign-up from a connector (signing in with Claude, a beta service on Claude Platform). First, when the returned `state` matches neither a saved request nor a flow your product started, or `iss` is missing or wrong, send the browser to an error page on your own site. Second, when you saved Claude's request more than 30 minutes earlier, don't redirect at all, and ask the person to connect again from Claude.